**Decision Guide: Does the Attio Integration for Claude Cover Your CRM Work?**

Attio's integration, listed in the Claude marketplace, lets users search, manage and update their Attio CRM (customer relationship management system) from Claude. The cases below compare common needs with what the listing claims and with the tools that it names for records.

**If you need to find a person or a company:** the listing says the whole CRM can be reached directly from Claude. It specifically mentions looking up contacts and companies, identifying decision makers and discovering email addresses.

**If you need to narrow down your pipeline:** according to the listing, the pipeline can be searched and filtered by stage, funding round, role, or location.

**If you need to read records:** the integration includes `search-records`, `list-records` and `get-records-by-ids`.

**If you need to add or change records:** three tools have names that match this work, and they are `create-record`, `update-record` and `upsert-record`.

**If you need attribute definitions:** the tool `list-attribute-definitions` completes the set of seven tools for CRM records and attributes.

As an illustration, a user who wants the companies at one pipeline stage, and then the decision makers at those companies, is asking for two things that the listing names: filtering by stage and finding decision makers.

When the needs match, the integration is added with the "Add to Claude" button on the Attio listing.